**One tool call, several results: indexing an Inference hooks transcript**

Storing a single result for each call can overwrite data in a verdict server for Inference hooks (Claude Enterprise only). With async tools, an application answers the call right away and delivers the actual output after the conversation has continued, and both arrive as `tool_result` blocks. Keeping a list preserves every block that repeats the same `tool_use_id`:

```python
results = {}
if block["type"] == "tool_result":  # run for each content block
    results.setdefault(block["tool_use_id"], []).append(block["content"])
```